**I know Spain and Italy probably have Claude, but what about the Balkans and the tiny Mediterranean states?**

Spain and Italy are supported, as are Portugal and Greece, and coverage reaches well beyond them. In the Balkans and along the Adriatic, Claude can be accessed in Albania, Bosnia and Herzegovina, Croatia, Montenegro, North Macedonia, Serbia and Slovenia. The small states are included too: Andorra, Malta, San Marino and Vatican City. Cyprus is supported under the name Republic of Cyprus, so in the Claude Help Center article "Where can I access Claude?" you will find it among the R entries. That makes sixteen Southern European locations where Claude is available.